The `error` object inside `result` explains why a workflow run, an execution of an agent-written program in Claude Managed Agents (beta), ended in failure:

```json
{"type": "error", "error": {"type": "timeout_error", "message": "..."}}
```

You can log `message` safely. Be ready for values your code doesn't recognize. An unknown `error.type` is still an error, while an unknown `result.type` means that the run ended some other way.